**Our Bedrock setup uses InvokeModel. Is the "Mantle" class relevant?**

*I inherited a Python service that reaches Claude on Amazon Bedrock through `InvokeModel`. I see `AnthropicBedrockMantle` in the `anthropic` package and can't tell whether it applies to us.*

The endpoint decides it. The Anthropic Python SDK has two Bedrock clients. `AnthropicBedrock` is the one for the `InvokeModel` API on the `bedrock-runtime` endpoint, which matches your service. `AnthropicBedrockMantle` is for the `bedrock-mantle` endpoint. Both classes come in the base package, and both need the same extra dependencies:

```bash
pip install "anthropic[bedrock]"
```

```python
from anthropic import AnthropicBedrock        # bedrock-runtime, InvokeModel
from anthropic import AnthropicBedrockMantle  # bedrock-mantle
```